**Q: Which tools come with Dremio Cloud in the Claude marketplace? Just a SQL runner?**

There is a tool named RunSqlQuery, but it is one of seven. The Dremio Cloud listing, which is built on Dremio's Model Context Protocol (MCP) server for giving AI agents access to lakehouse data, names these tools:

- GetFailedJobDetails
- BuildUsageReport
- GetRelevantMetrics
- RunSqlQuery
- GetSchemaOfTable
- GetTableOrViewLineage
- SemanticSearch

Four of the seven names begin with "Get": GetFailedJobDetails, GetRelevantMetrics, GetSchemaOfTable and GetTableOrViewLineage. The other three are BuildUsageReport, RunSqlQuery and SemanticSearch. According to the listing, queries made through the server are executed directly on data in the lakehouse.